**Thinking and the first token**

Thinking on Claude Platform matters because of how a response is produced. A Claude model such as Claude Opus 5.6 writes one token at a time, where a token is a word or part of one. Without thinking, the very first words already belong to the answer, which leaves no room to test an idea or catch a mistake beforehand. Thinking supplies that room. Tasks with several steps, including debugging, analysis and agent work, gain the most from it.